**Coming from microservices, my instinct is that smaller is always better. Should I split my Agent Skills as finely as possible?**

No, because scope can go wrong in both directions. Skills that are scoped too narrowly force several of them to load for a single task, which risks overhead and instructions that conflict with each other. Going to the opposite extreme has its own cost: a skill scoped too broadly becomes hard to activate precisely. The target lies between the two, with each skill covering one coherent unit of work that composes well with your other skills. If one ordinary task needs a whole stack of your skills loaded together, the split has likely gone too far.